Handed a root certificate by the network team of a shipyard, a developer must get her maintenance-log agents to accept the in-house mail relay. They run on self-hosted Claude Managed Agents with Docker Compose, and the server must trust the relay's certificate.

She looks in `.env` first. If `SSL_CERT_FILE` is already set, the certificate is added to that existing file. If it isn't, she does the following:

1. Save the certificate as `ca.pem` beside `docker-compose.yml`.
2. Run `chmod go+r ca.pem`.
3. Uncomment the mount to `/etc/cma-server/ca.pem` in `docker-compose.yml`, and add the mount to the `cma-server` service's own `volumes:` list if it has one.
4. Set `SSL_CERT_FILE=/etc/cma-server/ca.pem` in `.env`.

In either case, the server is restarted afterward with `docker compose up -d --force-recreate cma-server`.